Before relying on Claude for supplier research, a purchasing manager named Oskar wants to know what it can actually reach. His material is spread over websites, business apps and a folder on his computer.

Anthropic's Claude product overview lists five kinds of tool access. Web search finds current information. Connected apps are the apps he already uses, including interactive MCP apps. Files and folders covers what is already on his desktop. Browser use lets Claude browse and act on the web through Claude in Chrome and the built-in browser. Computer use lets Claude see and use the screen, and it is in beta.

For the local folder, Oskar needs the desktop app, which adds what web and mobile cannot reach: the folders and applications on his own computer.